Before combining fast mode with a plan for refused Claude API requests, a developer has two things to look up. One is the speed at which an attempt runs once another model takes over the request. The other is what to set, which is specified for each way of falling back. Claude Platform groups both answers under the topic Fallback with fast mode.